**Q: We added a second host to our Docker Compose MCP tunnel install and we go out through a forward proxy. How many CA fingerprints am I matching against the tunnel page?**

For that install, one. On a Claude Enterprise MCP tunnel, an added host uses its first host's certificate authority (CA), so it brings no new CA. Don't expect the forward proxy's CA in the comparison with **Certificates** on the tunnel's page, which the Owner performs after a setup token is revoked.

If the tunnel has other installs, print each one's fingerprint separately, stopped ones included. Use the install's own deployment directory on Docker Compose. On Helm, use the install's own name and cluster context.